**Decision guide: predicting how a restricted organization's Bundle request is answered**

In the Claude Tag API (beta, Claude Enterprise organizations only), certain organization setups block requests that add repositories, plugins, credentials, or domain entries to a Bundle. Work through the five questions in order and stop at the first yes. When several descriptions fit an organization, the earliest one determines the response.

1. **Does the organization have a restricted compliance configuration, such as zero data retention?** Adding returns `403` with `compliance_configuration_restricted`. A remove-only request gets the same `403`, as every `POST` does.
2. **Does it use a customer-managed encryption key (CMEK)?** Adding returns one of three responses: `403` `compliance_configuration_restricted`, `400` `cmek_operation_unsupported`, or `400` `cmek_not_ruled_out`. Removing can return `403`. Any request, even a read, can also get a `403` with no `error_code`.
3. **Is it approved for CMEK, or set up so that Anthropic cannot rule out such a key?** Adding returns `400` with `cmek_not_ruled_out`, and removing is allowed.
4. **Does it store its data outside the US?** Adding returns `503` on every try, and removing is allowed.
5. **Does it lack enablement to run Claude's sessions in the cloud?** Adding can return `403` with `remote_sessions_not_enabled`, and removing is allowed.

The order matters when descriptions overlap. An organization that is approved for CMEK and also stores data outside the US stops at question 3, so it sees `400` `cmek_not_ruled_out` and not `503`. One that stores data outside the US and also lacks cloud sessions stops at question 4 and sees `503`.

A status code alone doesn't always identify the cause, since `compliance_configuration_restricted` appears under questions 1 and 2, and `cmek_not_ruled_out` under 2 and 3. Ask your Anthropic account team what your organization can change.